`allowedMcpServers`, Claude Code's MCP server allowlist, is unset by default. In that state the `deniedMcpServers` denylist and other MCP restrictions decide which servers are blocked. An empty list has a very different effect: when the allowlist merged from the settings files is empty, Claude Code blocks every server that users add.